`AWS_BEARER_TOKEN_BEDROCK` is the environment variable that holds an Amazon Bedrock bearer token, a token used in place of AWS credentials when calling Claude on the `bedrock-runtime` endpoint. The Anthropic SDK reads this variable when it resolves credentials from the environment. Setting it is one of two routes, since an SDK client also accepts the token directly.